# The 30-day no-connection limit for SSH engines

The 30-day limit in Claude Desktop SSH remote sessions ends an idle Claude Code engine on a Linux or macOS host once 30 days go by without Claude Desktop connecting to the host's remote server. It requires Claude Desktop 1.52386.0 or later. Until then, barring other events, the idle engine stays on the host and keeps any credential the app passed to it. On Linux hosts, an administrator can set a shorter time.